**How a page can reach the DevTools port**

A list of the browser's open tabs, with the control address for each one, is available to whatever can connect to a DevTools port. If that port listens on loopback in the container where Claude's browser runs, a web page may be able to connect, as it may to any other listener there. This exposure exists for the SDK browser toolset (beta, Python and TypeScript) when the only network rules are enforced outside the container. Cloud firewalls and Kubernetes NetworkPolicy fall in that category, since neither observes loopback within the container.